**Q: New to Claude Code here. After I used `/ship`, lines like "Claude resuming /loop wakeup" and "/steward --tend" appeared in my session, and I never typed them. Should I stop what I'm doing?**

No, you can keep working as you are. Claude Code enters both `Claude resuming /loop wakeup` and `/steward --tend` itself. They appear when Claude checks your pull request during a watch. A watch is the ongoing work that Claude does on a pull request from your session. It begins after `/ship` reviews your change, or when you type `/steward` for a pull request that is already open.